**Tidying a tool library that covers GitHub and Slack**

As a set of Claude API tools grows across services, two cleanups make it easier for Claude to navigate. First, look for related operations, for instance `create_pr`, `review_pr` and `merge_pr`, and fold them into one tool whose `action` parameter picks the operation. Second, make each name reveal its service: `slack_send_message`, `github_list_prs`. The second step carries extra weight if the application uses tool search. These practices are called consolidation and namespacing.